To see how many Slack users are active in Claude Tag, a Claude Enterprise organization calls `GET /v1/organizations/analytics/summaries` (Get Activity Summaries in the Claude API) with a key that has the `read:analytics` scope. Activity on a single day appears in `claude_tag_daily_active_user_count`. The count over a rolling 7 days is `claude_tag_weekly_active_user_count`, and the count over a rolling 28 days is `claude_tag_monthly_active_user_count`. These values can be null, and they appear only where the deployment offers Claude Tag reporting.